**PHP 8.1 support versus PHP 8.3 in CI**

CI (continuous integration) for the Anthropic SDK for PHP runs version 8.3, yet the package supports 8.1. Code in the SDK must therefore avoid functions that PHP added after 8.1, for instance `array_any()`, `array_find()`, `mb_str_pad()`, `str_increment()`, `json_validate()` and `ini_parse_quantity()`. Calling one of them, or any other post-8.1 function, is flagged as "Important" by the review instructions in `REVIEW.md` of the anthropics/anthropic-sdk-php repository.